`expires_in_seconds` is optional on a Claude Files API upload, and leaving it out produces a file with no expiry. Such a file stays stored until it is deleted. With `client.files` in the Anthropic Python SDK (0.124.0 or later) and no beta header, the file's `expires_at` value is `None`:

```python
uploaded = client.files.upload(file=Path("report.pdf"))
print(uploaded.expires_at)  # None
```

Removing the file later takes an explicit call, `client.files.delete(uploaded.id)`.